**Whether your plugins follow you into a Claude Code worktree**

When you start a Claude Code CLI session in a second checkout of a repository, made as a git worktree, plugins installed earlier from the main checkout can load there too. Three things must line up. The plugins were installed at project scope, the worktree belongs to the same repository as the main checkout, and the plugins are enabled in settings. The file that decides the last point is the one inside the worktree itself: `.claude/settings.json`.